Memory use spikes on a small background worker whenever a farm equipment dealer adds a thick service manual to its Ruby parts-lookup tool. The worker reads the whole manual into a string and then sends that string to the Claude API.

The Anthropic Ruby SDK can take the file's location in place of its contents. Passing a `Pathname`, Ruby's object for a file path, to `anthropic.files.upload` avoids paging a large file into memory. The script needs `require "pathname"` first.

```ruby
require "pathname"

anthropic = Anthropic::Client.new
file_metadata = anthropic.files.upload(file: Pathname("/manuals/harvester-service-manual"))

puts(file_metadata.id)
```

A `Pathname` has a second effect that suits the dealer: it sends the file name along with the upload. The returned object's `id` is the ID of the uploaded file, which the tool can store next to the manual's catalog entry.